To see how a regulatory change compares with the policy library, a user of Anthropic's Claude for Legal regulatory-legal plugin runs a diff with `/regulatory-legal:policy-diff`. Finding out which items have been flagged and remain unclosed is a different task, handled by the gaps tracker. That tracker is opened by the gap-surfacer skill, invoked as `/regulatory-legal:gaps`. What these commands return is a draft that an attorney reviews, not a legal conclusion.